**A Claude Tag request with an unknown Bundle and other mistakes**

When a well-formed request has several problems and one is a valid Bundle ID that doesn't exist or is owned by a different organization, the beta Claude Tag API for Claude Enterprise organizations answers `404` regardless of the other errors. A valid channel or workspace ID outside the caller's organization also yields `404`. The outcome differs for a value that isn't a valid identifier of its kind in the first place, which returns `400`.